**Test plan: verifying a move off `code_execution_20250522`**

*Change under test.* An application that calls the Claude Messages API replaces the legacy, Python-only code execution tool with a current version. The request edit is one line in the tool definition:

```diff
- "type": "code_execution_20250522"
+ "type": "code_execution_20250825"
```

*Test 1: Python results are unchanged.* Replay prompts in which Claude runs Python, such as computing summary statistics. Existing Python execution works exactly as it did, and Python-only workflows need no rework, so this test confirms that the tasks still complete.

*Test 2: nothing waits for the old block.* Search the codebase for the string `code_execution_result`. Once the tool type is current, the API no longer sends the earlier Python result blocks, so a branch that matches only that type never fires. Each match needs a replacement. Note that `bash_code_execution_result` contains the same substring, so read each hit rather than counting them.

*Test 3: Bash output is read.* Send a prompt that makes Claude run a command, and check that the parser handles `bash_code_execution_result`. A sample fixture:

```json
{"type": "bash_code_execution_result", "stdout": "42", "stderr": "", "return_code": 0, "content": []}
```

*Test 4: file operations are read.* Ask Claude to create or edit a file, and check that the parser accepts the `text_editor_code_execution_*_result` types.

*Scope.* Tests 2 through 4 matter for applications that inspect response blocks in code. That programmatic parsing is the one part of a Python-only workflow that the upgrade can break.